**Q: User picked an option for Claude's question in my Claude Agent SDK app. Do I send back the option index, keyed by header?**

Neither. Replies to an `AskUserQuestion` call (Claude's tool for clarifying questions) go in an `answers` object. Each key is the text of the question's `question` field, and each value is the `label` of the option the user selected. If Claude asked "How should I format the output?" and the user chose the option labeled "Summary", the object is:

```json
{ "How should I format the output?": "Summary" }
```

Your `canUseTool` callback (`can_use_tool` in Python) returns that object in an allow result's updated input, alongside the original `questions` array.